An independent M&A consultant has a PowerPoint file with her firm's logo and layouts, but she has never turned it into anything Claude can load as a skill. She can still get a company profile in her own design. The `/one-pager` command of the Investment Banking plugin, in Anthropic's anthropics/financial-services repository, covers the case where its check of the skills directory finds no PPT template skills. Claude then asks:

"Do you have a branded PowerPoint template file to use? If so, provide the path. Otherwise I'll use a clean professional format."

If she supplies the path, Claude analyzes the template's structure to understand its layouts and uses an appropriate layout for the one-pager content. If she has no file to offer, the one-page strip profile is built in a clean professional format instead.